The one irreversible step comes at the very end when you bring your own AWS KMS key to a workspace on Claude Platform on AWS. Before it, the key has to exist in AWS with your key policy applied, its ARN has to be copied, and that ARN has to be registered as an encryption key in the Claude Console. Only then do you attach the key to the workspace, and there is no undoing that. This create, copy, add and attach sequence is how customer-managed encryption keys (CMEK) are set up.